**Go tool runner: ways to run it?**

The Claude API's Go SDK has a beta tool runner (`BetaToolRunner`), which handles the loop of calling Claude, running the requested tools and returning their results. After you create one with `client.Beta.Messages.NewToolRunner`, you can drive it three ways:

- `RunToCompletion()` suits simple one-shot usage. It runs until Claude produces a final response and returns a `*BetaMessage`.
- `All()` is an iterator for processing each message in the conversation.
- `NextMessage()` moves through the conversation step by step.

The one-shot form looks like this:

```go
message, err := runner.RunToCompletion(context.Background())
if err != nil {
    log.Fatal(err)
}
```

Pick `All()` or `NextMessage()` when the final answer alone isn't enough and you want to read the messages along the way.